Zainab has a federation rule ready and her workload's token mounted as a file. The rule spans two workspaces, one for research and one for product, and she isn't sure which fields the Claude apps gateway needs from her.

A Workload Identity Federation `auth` block, which lets the gateway trade a mounted OIDC JWT for a short-lived bearer, goes on a `provider: anthropic` upstream in `gateway.yaml`. It sets three fields: `federation_rule_id`, `organization_id` and `identity_token_file`. A fourth, `workspace_id`, becomes required when the rule covers more than one workspace, which is Zainab's situation. `service_account_id` is optional and acts as an expected-target check.

```yaml
upstreams:
  - provider: anthropic
    auth:
      federation_rule_id: ${ANTHROPIC_FEDERATION_RULE_ID}
      organization_id: ${ANTHROPIC_ORGANIZATION_ID}
      identity_token_file: /var/run/secrets/anthropic/id-token
      workspace_id: wrkspc_...
      # service_account_id: svac_...
```

She fills in her full `wrkspc_...` ID and leaves the `svac_...` line commented out.